**Q: We're on a Team plan and want an outside contractor on our Claude whiteboard. Is that possible, and how?**

It is possible. To bring anyone onto a board in Claude Whiteboards (in beta), open the board and click "Share." People outside your organization can join if you invite them by email.

One condition applies to your plan. On Team and Enterprise plans, the setting "Email invitations outside your organization" needs to be on, and it's found in Organization settings > Artifacts. Make sure that setting is on first, then open the board, click "Share," and invite the contractor by email.